The smallest set of outputs that lets you start a Managed Agents session from a Terraform configuration has two entries: one identifies the agent and one identifies the environment. Publishing them as outputs matters because the Anthropic Terraform provider has no session resource, which leaves session creation to a separate step such as an SDK call. A session may name more than these two values, but it can't do without either. They are the agent's `id` and the `environment_id`.